Sana maintains a utility library that several teams depend on. She would like Claude Code's help with a refactor, but she is uneasy about an assistant changing files before she knows which ones are involved, so she has kept it away from that repository.

Plan mode in Claude Code answers this worry. It shows exactly which files will be touched before any edit is made. To reach it, Sana presses Shift+Tab until she sees "plan," then describes the refactor. Claude Code lays out the files it intends to touch before changing anything, so she can see the reach of the change first. That preview is the reason the Claude Code champion kit gives, in its example posts, for an engineer being comfortable using the tool on shared code.